**Side by side: the chat call and the compaction call**

A Python SDK program that uses keep-tail compaction (beta, select models) calls `client.beta.messages.create` for two purposes. One call answers the user. The other summarizes the older turns so that recent ones can be kept word for word behind the summary. In Anthropic's recipe-app example they compare like this:

| Argument | Chat call | Compaction call |
| --- | --- | --- |
| `model` | `"claude-opus-5-6"` | `"claude-opus-5-6"` |
| `system` | `SYSTEM` | `SYSTEM` |
| `betas` | `["compact-2026-09-04"]` | `["compact-2026-09-04"]` |
| `max_tokens` | `8192` | `16000` |
| `messages` | `history` | `older`, the messages before the cut |
| `compaction` | not passed | `{"type": "summarize"}` |

The `betas` row deserves attention. The header is needed on the compaction request and again on the request that continues from the returned block.

After a chat call, the program stores the complete reply in its `list[BetaMessageParam]` and measures the conversation:

```python
history.append({"role": "assistant", "content": response.content})
conversation_tokens = response.usage.input_tokens + response.usage.output_tokens
```

Counting input alone would leave out the new reply, which the next request also carries. The total is compared with `COMPACT_AT_TOKENS`. The example's value of 2000 is artificially small so that a short demo compacts; choose a figure near your true input budget.

The smallest case shows how little the compaction call may contain. When a history has two turns and the second is kept, `messages` holds two entries, the opening `user` message and the `assistant` reply to it. Those entries, `"model": "claude-opus-5-6"`, `"max_tokens": 16000` and `"compaction": { "type": "summarize" }` make up the JSON body.